Three alerts have fired inside half an hour, for inventory, checkout and cart, and the person coordinating the response needs to know whether this is one problem or three. That is the opening scenario of Anthropic's "Ship Your First Managed Agent" workshop in the anthropics/cwc-workshops repository, and its `incident-triage-runbook` skill gives the agent a way to record the link between alerts, which it calls pages.

The findings JSON, saved to `/workspace/findings/<INCIDENT_ID>.json` when the agent has an incident id, ends with this field:

```json
"caused_by_incident": null
```

The template shows it as `null`. When the service under investigation is a victim of another page's incident, the agent sets `caused_by_incident` to that other page's id. The coordinator can then see from the findings files which incident was caused by which, and the postmortem is built from those files.